**Q: We control response shape in two ways on Claude Opus 4.5: some calls prewrite the beginning of the answer, and our Go calls use the output format option. What replaces each on Claude Fable 5.2?**

Prewriting the start of the answer is called an assistant prefill. For code from Claude Opus 4.5 or earlier, replace prefills with instructions in the system prompt.

The `output_format` parameter becomes `output_config.format`, spelled differently by SDK:

- **Go and C#:** `OutputConfig.Format`
- **Java and PHP:** `outputConfig.format`
- **Ruby:** `output_config.format_`

One exception changes the second step. If your organization uses customer-managed encryption keys (CMEK), Claude Fable 5.2 doesn't support structured outputs there. Send neither `output_format` nor `output_config.format`, and validate the JSON in your own code.